The proxy is Anthropic's routing component in the tunnel stack, the two containers that you run in your network for MCP tunnels on Claude Platform (research preview). It has three jobs. It terminates inner TLS, the encrypted session that begins at Anthropic's back end. It validates that upstream IP addresses fall within an allowed range. It also routes each request, based on hostname, to an upstream MCP server, meaning an MCP server in your private network.